**Q: How can I tell where a Claude Tag setting in a channel is coming from? I'd rather not guess.**

Read what applies in that channel through the Claude Tag API. The result shows each setting and where it comes from, which makes it a good first step when you're debugging a channel's configuration. It answers the question "what is in effect here?"; for "which settings did a change touch?", look at the Claude Tag Activity Feed events instead.

The API is in beta and is open to Claude Enterprise organizations only. Send an Enterprise Admin API key in the `x-api-key` header, and include the beta header, because every endpoint returns `404` without it:

```text
anthropic-beta: experimental-claude-tag-2026-10-21
```